Hanna works on the API package of a very large monorepo and often has Claude Code work in a worktree, a separate checkout of the repository. Her tasks touch `packages/api/` and sometimes `packages/shared/`, yet she finds the frontend and many other directories in the checkout too. She has considered writing a script that clears out the unneeded folders afterward.

Claude Code has a setting for this, named `worktree.sparsePaths`. When Claude creates a worktree, the setting makes it check out only the directories that a task needs. Hanna would use it to limit the checkout to the API and shared library directories and drop the idea of a cleanup script.

The setting applies to worktree creation. Other needs have their own settings, such as `claudeMdExcludes` for skipping CLAUDE.md instruction files, and all of them can be layered with `worktree.sparsePaths`.